**Picking which MCP Inspector client runs**

Running the MCP (Model Context Protocol) Inspector with no mode specified gives you the web client, because that is the launcher's default. To get the CLI client or the TUI client instead, add `--cli` or `--tui` to the `mcp-inspector` command; `--web` names the default explicitly. If you see the error `Specify at most one of --web, --cli, or --tui.`, the command contained more than one of these mode flags, and all but one must be removed.

```bash
mcp-inspector --tui
```